To rule out version trouble in a Zoom Meeting SDK project on Unreal, two pairings get checked: the Unreal engine version against the package, for compatibility, and the wrapper package version against the documentation, which should belong to one release family. The Zoom plugin for Claude, a partner-built plugin in Anthropic's knowledge-work-plugins GitHub repository, gives these checks in its Unreal troubleshooting guide and labels them "Version mismatch issues".